# Recipe: a synchronous helper that prints Claude's reply and returns the Message (Java)

**Use it for** a command-line tool built on the Anthropic Java SDK that shows text as Claude generates it and hands the complete reply to its caller.

**Ingredients.** You need a synchronous `AnthropicClient`, a `MessageCreateParams` request, and a `MessageAccumulator`, the SDK helper that rebuilds a `Message` from stream events.

```java
import com.anthropic.client.AnthropicClient;
import com.anthropic.core.http.StreamResponse;
import com.anthropic.helpers.MessageAccumulator;
import com.anthropic.models.messages.Message;
import com.anthropic.models.messages.MessageCreateParams;
import com.anthropic.models.messages.RawMessageStreamEvent;

Message printAndCollect(AnthropicClient client, MessageCreateParams createParams) {
    MessageAccumulator messageAccumulator = MessageAccumulator.create();

    try (StreamResponse<RawMessageStreamEvent> streamResponse =
             client.messages().createStreaming(createParams)) {
        streamResponse.stream()
            .peek(messageAccumulator::accumulate)
            .flatMap(event -> event.contentBlockDelta().stream())
            .flatMap(deltaEvent -> deltaEvent.delta().text().stream())
            .forEach(textDelta -> IO.print(textDelta.text()));
    }

    return messageAccumulator.message();
}
```

**Method.**

1. Obtain the accumulator from the static factory `MessageAccumulator.create()` before the stream opens.
2. Open the stream as the resource of a try-with-resources statement. The synchronous `createStreaming` call returns a `StreamResponse<RawMessageStreamEvent>` from `com.anthropic.core.http`, and its `stream()` method supplies the chunks.
3. Put `peek(messageAccumulator::accumulate)` first in the pipeline, ahead of both `flatMap` steps, so that each event is recorded.
4. Let the remaining steps narrow the events down to text and print it.
5. Call `message()` after the block, when the stream is over.

**Variation.** If the stream should produce a `BetaMessage`, substitute `BetaMessageAccumulator`. It is used in the same manner: create it, feed it each event, and collect the result at the end.

**JDK note.** The SDK supports Java 8 and later, while this listing uses JDK 25 output through `IO`. On an earlier JDK, print with `System.out` instead.